Columns, data binding and configuration are typical subjects of questions about dxDataGrid, the DevExtreme DataGrid component. DevExpress addresses them for Angular, React, Vue, jQuery and ASP.NET Core Controls with a skill in its Claude marketplace plugin, Dx Devextreme. The skill that helps developers with this component is named devextreme-datagrid.